Months ago, Hana saved the ID of an eligibility list version in a configuration file. The download worked at the time. Today the same request to the Claude API comes back with HTTP 404, although nobody has edited the ID.

She should look at `error.details.error_code` in the response body. When the Download Eligibility List endpoint returns 404 with `eligibility_list_file_retired`, the file belonging to that version has been retired. The remedy is to list the versions again and download the newest one, passing its `elst_...` ID to `GET /v1/user_profiles/eligibility_lists/{eligibility_list_id}/content`.

The status alone is not enough to diagnose this, because `eligibility_list_not_found` also uses 404. Hana's new request still needs `platform-efs-attestation-2026-11-05` in the `anthropic-beta` header, as the endpoint is in beta, and it remains available only to platforms that Anthropic has approved for this.